**Can an Agent Skill include exact templates and hard constraints?**

A template for output format, a constraint such as "never output PII," and instructions tied to a particular tool are all worth including in an Agent Skill. These items can be as specific as the task needs, provided the skill's overall approach still generalizes beyond a single instance. That condition is the actual point of the Agent Skills guideline to favor procedures over declarations, under which a skill teaches how to approach a class of problems.